**Q: Our federation rule is supposed to apply to the whole organization. If I list its workspaces through the Claude API, will that list show me everywhere the rule applies?**

Not for a rule like that. List Federation Rule Workspaces (`GET /v1/organizations/federation_rules/{federation_rule_id}/workspaces`) returns explicit per-workspace enablements only. Two other ways of scoping a rule are not reported by it: the `applies_to_all_workspaces` setting and a legacy single `workspace_id`. For rules that use either one, check those fields on the federation rule itself. A complete picture of a rule's reach therefore combines this list with the rule's own fields. The list call needs an `org:admin` OAuth access token and does not accept Admin API keys.